**Moving Claude Desktop data to another computer under Claude for Government**

A member who switches to a different computer can carry their Claude Desktop data across as a zip file, provided two conditions hold. The app must be version 6.6395.0 or later, and a Config page setting that starts out turned off must be enabled. That setting arrived in Claude for Government release 2026.11.17.1 under the name **Export and import between computers**.